**Q: What goes at the top of the file in a Zoom Video SDK Linux C++ program?**

A: The C++ quick start in the video-sdk/linux skill of the partner-built Zoom plugin for Claude (anthropics/knowledge-work-plugins) opens with three includes and one macro. The headers are `zoom_video_sdk_api.h`, `zoom_video_sdk_interface.h` and `zoom_video_sdk_delegate_interface.h`. After them comes the `USING_ZOOM_VIDEO_SDK_NAMESPACE` macro, written on its own line with no semicolon. The quick start then creates the SDK object, which is the first of its four steps toward joining a session.

```cpp
#include "zoom_video_sdk_api.h"
#include "zoom_video_sdk_interface.h"
#include "zoom_video_sdk_delegate_interface.h"

USING_ZOOM_VIDEO_SDK_NAMESPACE

IZoomVideoSDK* sdk = CreateZoomVideoSDKObj();
```